A backend engineer at a nonprofit is writing a form where colleagues tick which kinds of web request a Claude Tag host rule should cover. He needs the full set of checkboxes and the exact spelling of each. The Claude API's beta type `BetaClaudeTagBundleDomainMethod` supplies them. It is the HTTP method type for Bundle Domains, the rules in a Claude Tag Bundle that allow or block requests to hosts, and it takes one of seven values:

```
"GET"
"HEAD"
"POST"
"PUT"
"PATCH"
"DELETE"
"OPTIONS"
```

All seven are uppercase strings, and his form should offer only these. One default is worth reflecting in the form: allowing a named host covers only `GET`, `HEAD` and `OPTIONS` by default, so `POST`, `PUT`, `PATCH` and `DELETE` fall outside that default coverage.